The Meeting SDK 5-Minute Preflight Runbook is a checklist stored at `skills/meeting-sdk/RUNBOOK.md` inside the partner-built Zoom plugin in Anthropic's knowledge-work-plugins repository on GitHub. It is meant to be used before deep debugging, and its aim is to catch high-frequency Zoom Meeting SDK failures quickly. The runbook calls itself an operational convention that is recommended, not a required skill file. It identifies `SKILL.md` as the standard entrypoint for an agent skill.